**Claude model names in Setup and the Enterprise Admin Console**

The model list in Setup began showing Claude models by name in Claude Desktop v20.12914.0 (2026-12-31), for third-party (3P) deployments. The Enterprise Admin Console gained the names too, for Amazon Bedrock outside the US. Models marked (global) let AWS process requests in any region. Names did not show for Bedrock Mantle, AWS GovCloud, or Vertex AI in a single region.